A podcast network's release routine treats green health checks as proof that a change worked. The team now manages the certificate for the connection through which Claude searches episode transcripts, and they intend to judge a certificate swap the same way.

Health status can't confirm this change. With an MCP tunnel in Claude Enterprise that uses your own certificates, the proxy can't detect a server certificate that the tunnel doesn't trust. The tunnel stack looks healthy while each request fails.

The fix for the routine is a check ahead of deployment, for every server certificate the team issues. First, an Owner confirms that the certificate authority (CA) is active under **Certificates** on the tunnel's page, unless the CA was added earlier in the same task. Then OpenSSL 3 checks the trust, hostnames, and key of `tls.crt` and `tls.key`.